Chat on claude.ai copies a custom skill's whole folder, scripts included, into the code execution sandbox. For that reason, a script's path in `SKILL.md`, the skill's instruction file, should also be kept readable relative to `SKILL.md` itself. This is in addition to writing the path with `${CLAUDE_SKILL_DIR}`, the placeholder that Claude Code and Cowork replace with the skill's folder. For a script named `render.py`, the relative path is:

```text
scripts/render.py
```